A construction-estimating company now reviews agent safety results in a daily standup and wants the alert emails silenced. An administrator deletes the addresses one at a time until the list is blank, applies the change, and finds that the self-hosted Claude Managed Agents server no longer starts.

The server doesn't start with an empty `mail.recipients` list. To stop all email from risk detection, the feature that reviews sessions and sends these alerts, remove the entire `mail` section from the settings file and apply the change.

Editing the list is the right method for a narrower goal. When one person wants to stop receiving the emails, an administrator removes that address from `mail.recipients`, leaves at least one other address in place, and applies the change. The person receiving the mail asks an administrator to do this.